Changing, sharing and deleting a user's Bota recordings are all outside what Claude can do with them; its access is limited to searching, reading and playing. Claude also opens a recording only once the user has asked about it. These limits come from the marketplace listing for the Bota plugin, which describes the plugin as read-only.